After a demand letter is triaged, five practical questions remain: has a legal hold gone out, is there a matter in the log, who is the assigned counsel, has insurance been tendered, and who among the GC, CFO or business lead was escalated to, and when? A missing hold is addressed by running `/legal-hold [slug] --issue`. These items form the immediate-actions checklist in the triage template of `/demand-received`, a skill in the litigation-legal plugin of Anthropic's claude-for-legal repository.